**How to record Claude Mythos 5 in an internal model inventory**

A platform team that lists the models its engineers may call needs four fields to be right for Claude Mythos 5.

**Purpose.** Note Anthropic's own description: the most capable model for cybersecurity and biology research, with verification required.

**Access condition.** State that only organizations verified through Anthropic's verification programs can use the model. If the organization is not yet verified, the next step is an application to the program that covers its use case, such as the Cyber Verification Program.

**Identifiers.** Claude Mythos 5 is offered on five platforms, and only one of them changes the ID. A plain Python dictionary captures the mapping, with keys of the team's own choosing:

```python
MYTHOS_5_IDS = {
    "claude_api": "claude-mythos-5",
    "amazon_bedrock": "anthropic.claude-mythos-5",
    "microsoft_foundry": "claude-mythos-5",
    "google_cloud_google_managed": "claude-mythos-5",
    "google_cloud_anthropic_managed": "claude-mythos-5",
}
```

The last two entries stand for Claude Models on Google Cloud (Google managed) and Claude Models on Google Cloud (Anthropic managed). Amazon Bedrock alone carries the `anthropic.` prefix.

**Lifecycle.** Enter June 9, 2026 as the date the model was released and "Active (verification required)" as its status. For retirement, copy the wording exactly: not sooner than June 9, 2027. Writing the bare date would turn a lower bound into a fixed deadline, and readers of the inventory would draw the wrong conclusion from it.